**Which plan a life sciences user needs**

A scientist working alone who wants Claude's life sciences tools has three account types to choose from: Claude Pro, Claude Max and Claude Ultra. When a whole group needs the tools, the route is Claude for Work. An organization with enterprise-level questions should contact the Sales team at Anthropic. These are the ways into Claude for Life Sciences, which connects Claude to systems used in R&D, clinical operations and regulatory affairs.